`base_url` is the `ant` CLI profile setting to fix explicitly when preparing an `admin` profile for Anthropic's Admin API. A profile that already exists holds on to the base URL used at its first login, so the `--base-url` flag on a later `ant auth login` is not enough to rely on. After logging in with the `org:admin` scope, set the value directly:

```bash
ant profile set base_url https://api.anthropic.com --profile admin
```